# Questions and answers: external authorization in MCP

These answers cover the Model Context Protocol (MCP) specification 2026-07-28. URL mode elicitation is a server request that points the user to an external URL; it was introduced in version `2025-11-25`, and its design may change.

**What is external authorization?**
It is an optional authorization between an MCP server and a third-party resource server, started through URL mode elicitation. It differs from MCP authorization, which is the required OAuth flow connecting the MCP client to the MCP server.

**When would a server need it?**
Suppose an MCP server integrates with several outside services. A connected client calls a tool that depends on one of them, and the server needs credentials for that service before it can proceed.

**Which OAuth role does the MCP server play?**
Two roles. The MCP client sees it as an OAuth resource server. The third-party resource server sees it as an OAuth client.

**The client already sends credentials. Can the server reuse them upstream?**
No. An MCP server MUST NOT use the client's credentials for a third-party service. The name for that practice is token passthrough, and it is forbidden.

**Who grants the access, then?**
The user does, and the user MUST authorize the MCP server directly. That exchange takes place outside the MCP protocol, with no involvement from the MCP client.

**May the client hold a copy of the third-party token?**
It may not. Credentials obtained through URL mode elicitation are distinct from those the client uses for the MCP server. They MUST NOT transit through the client, and the server MUST NOT send them there. Keeping them out of the client's sight protects the security boundary.